At 5 p.m. an engineering coordinator for a library catalog vendor exports today's Claude Code numbers. At 7 p.m. she exports them again and gets higher totals, although everyone logged off at five. She files a bug against the export script.

The script is fine. The Claude Code Analytics API includes only data older than 1 hour in its responses, so the first export could not contain work done after about 4 p.m. The cutoff exists to keep paginated results consistent. Results come in pages: while `has_more` is `true`, you send the `next_page` value as the `page` parameter, and each pagination session keeps a consistent data boundary so that records are neither missed nor duplicated.

To get a complete day, query it once that UTC day has been over for more than an hour. Label any same-day export as missing the latest hour. For real-time monitoring, consider the OpenTelemetry integration.